**Questions and Answers on the Alpha Vantage MCP Server**

*What kinds of work is the Alpha Vantage MCP Server designed for?*
Its listing in the Claude marketplace says it is built for portfolio analysis, valuation modeling, quantitative research and agentic workflows. By the same account, it suits tasks as small as a quick ticker lookup and as large as a multi-step financial analysis.

*Can it help follow corporate events?*
Yes. The server tracks earnings calendars and IPO (initial public offering) calendars, and it can ingest the transcripts of earnings calls. Stock splits and dividends can also be reviewed.

*Does it show ownership activity?*
It can monitor both insider transactions and institutional holdings.

*How does it handle volatility and correlation?*
These come from its analytics, which are offered in rolling and fixed-window forms and also cover performance metrics. The tools are named `ANALYTICS_SLIDING_WINDOW` and `ANALYTICS_FIXED_WINDOW`. The marketplace listing describes these analytics, together with the server's technical indicators, as ideal for backtesting (testing a strategy on past data) and for building trading strategies.

*Is economic data included?*
It is. The Alpha Vantage MCP Server provides economic indicators such as the federal funds rate, treasury yields, unemployment, inflation, CPI (the consumer price index) and GDP (gross domestic product).

*What might a multi-step request look like?*
A user could ask Claude to check the earnings calendar for a portfolio's holdings, compute their correlation over a fixed window, and set the result beside treasury yields and inflation.